A carpenter's measurement helper uses a two-sentence system prompt that never varies. Its developer turned on prompt caching, confirmed that nothing in the prompt moves between turns, and still sees no tokens read from the cache.

Identical requests do not guarantee a hit. Cache diagnostics on the Messages API makes this visible: pass the previous response's `id` as `previous_message_id` in the `diagnostics` object, and the response can come back with `diagnostics: null` while `usage.cache_read_input_tokens` stays low or zero. On a turn with a real previous `id`, that pairing means the requests match but there was no cache entry to read.

Two causes explain it. Either the cache entry had expired, or the prompt is shorter than the minimum cacheable length for prompt caching. With such a brief prompt, the length is the natural thing to check first, followed by the gap between turns.